To prepare for a core project commitment falling through, a researcher can write down four things about every choice being held constant. These are the reason for holding it, the parts of the project that would break without it, the choice that could be loosened as a fallback, and the different project that would follow from anchoring elsewhere. Anthropic's bio-research plugin sets out this routine as Phase 7, Scenario Planning, in its Parameter Fixation Strategy reference.